Hannah, a freelance designer with a MacBook, is getting ready for Anthropic's Eval-Driven Agent Development workshop, where attendees build an eval for a Claude Managed Agent that makes slide decks. Her terminal says it cannot find the command that the workshop uses to create the agent and its cloud environment.

The missing tool is the `ant` CLI. According to the workshop's README, macOS users install it with Homebrew:

```bash
brew install anthropics/tap/ant
```

The workshop needs version 1.6.0 or higher, so Hannah confirms the install afterwards:

```bash
ant --version
```

That Homebrew command is the macOS route. Her colleague, who works on a Linux laptop, gets no install command from the README, which points to the docs for Linux and Windows installation. Once `ant` is in place, Hannah can run `ant beta:environments create` and `ant beta:agents create` as the workshop requires.